`cache_read_input_tokens`, `cache_creation_input_tokens` and `input_tokens` settle into a predictable pattern when prompt caching works in a steady multi-turn Claude API loop. The first covers the whole prior prefix and climbs with each turn. The second stays small relative to the conversation, since only the latest addition is written to cache. The third holds just the tail, meaning whatever follows the last `cache_control` breakpoint. Together these three `usage` values form the healthy-loop signature.